At 300+ words, a marketing asset receives a bulleted diff of changes rather than the whole text pasted back. Between 50 and 300 words, it comes back as revised copy with fixes applied inline. Below 50 words, or for a tweet, headline, tagline or short ad, the result must be copy that can be pasted straight into the asset, never a description of what changed. These thresholds govern the suggested revision in marketing-claims-review, a skill in the product-legal plugin of Anthropic's claude-for-legal repository.